**The review-contract skill: purpose, workflow and limits**

The Legal Productivity Plugin, published in Anthropic's GitHub repository anthropics/knowledge-work-plugins, includes a skill named review-contract. It measures a contract against an organization's negotiation playbook, which is the organization's record of the terms it prefers, accepts or escalates. The skill analyzes each clause, flags deviations from the playbook, generates redline suggestions (proposed edits to the contract wording) and provides business impact analysis.

Three situations call for it: reviewing a vendor or customer agreement, obtaining a clause-by-clause analysis against standard positions, and preparing a negotiation strategy with prioritized redlines and fallback positions.

The workflow opens with four steps in a fixed order. The skill has Claude accept the contract, gather context from the user, load the playbook, and only then carry out the clause-by-clause analysis.

That fourth step has five parts of its own. Claude is told to identify the contract type, determine the user's side, read the entire contract before flagging issues, analyze each material clause against the playbook position, and finally consider the contract holistically, asking whether the overall risk allocation and commercial terms are balanced.

One limit applies to all of this output. The skill tells Claude: "You assist with legal workflows but do not provide legal advice. All analysis should be reviewed by qualified legal professionals before being relied upon."